The Granola plugin for Claude, which connects Claude to the Granola AI notepad for meetings, lists these tools for finding and reading meeting content on its Claude Marketplace page:

```
search_meetings
search_transcripts
get_meetings
get_meeting_transcript
get_agent_brief
get_meeting_attachment
query_granola_meetings
```

Two of the names begin with `search_`, four begin with `get_`, and one begins with `query_`. Transcripts and full meeting history need a Granola Business or Enterprise plan.